Amara supervises a small team of human moderators, and lately more items are landing in their queue without a clear decision. She wonders whether to hire or to investigate.

Her platform uses the pipeline from the Claude Cookbook guide "Content policy enforcement with Claude", in which Claude extracts typed fields from each submission and a rule engine with three-valued logic produces the verdict. For production, the guide says to route `needs_review` verdicts to humans and to watch their rate. Amara should also look at nulls per field, meaning cases where extraction returned no definite value. Rising nulls on one field usually mean that its description needs work. Field descriptions double as extraction instructions, so the remedy is to sharpen that description and re-run the evaluation on labeled samples.